Ten sections make up a campaign brief generated with Anthropic's Marketing plugin, and one of them, Budget Allocation, appears only when a budget was given. The brief opens with Campaign Overview, Target Audience, and Key Messages. It moves on to Channel Strategy, Content Calendar, Content Pieces Needed, and Success Metrics, and after Budget Allocation it closes with Risks and Mitigations and Next Steps. This structure is defined by the plugin's campaign-plan skill.